**One report across all my ad accounts. Which part of the Hermoso plugin does that?**

That is `ads-report`, a component of the Hermoso Ads Reporting plugin for Claude. Hermoso AI describes its job as pulling "one honest performance report" across the ad accounts you have connected yourself through Hermoso. The platforms it covers are Meta, Google Ads, LinkedIn, TikTok, Microsoft Advertising, Reddit, Pinterest, X and ChatGPT Ads. Like the rest of the plugin, it is read-only, and a Hermoso account (free to start) is required.